An agency owner, Rafael, has two automation jobs. One produces client copy that must pass a fixed checklist. The other is a report that splits neatly into separate chunks. He suspects they need different setups.

Two of the five coordination patterns in Anthropic's article "Building multi-agent systems: When and how to use them" fit. In generator-verifier, a generator and a verifier loop until the output is accepted; the article recommends it for quality-critical output with explicit evaluation criteria. In orchestrator-subagent, a lead agent plans and delegates, and each subagent ends after one bounded task; it suits a task that breaks down clearly.

Rafael's checklist supplies the explicit criteria, so the copy job uses a generator and verifier. The report goes to a lead agent that hands each chunk to a subagent that finishes once its piece is done.